**Q: I heard that Claude apps gateway replicas are stateless, so I skipped backups for its Postgres. Is that safe?**

Not if you use spend limits. The replicas of the Claude apps gateway are stateless because the gateway's state lives in its PostgreSQL database. Spend counters sit in the `spend` table, and your configured spend caps and pooled budgets sit in `spend_limits`.

If you lose the database, you lose both the spend tracking and the caps. Operators who run the gateway with spend limits should therefore back up the database regularly, whether it is self-hosted or a managed PostgreSQL service.